**Opus and Sonnet IDs covered by Anthropic SDK tracing**

Anthropic SDK OpenTelemetry tracing, a stable feature that emits spans for SDK requests and tool runner tool uses, supports seven Opus models and four Sonnet models.

- **Opus:** `claude-opus-5-6`, `claude-opus-5-5`, `claude-opus-5`, `claude-opus-4-8`, `claude-opus-4-7`, `claude-opus-4-6`, `claude-opus-4-5-20251101`
- **Sonnet:** `claude-sonnet-5-6`, `claude-sonnet-5-5`, `claude-sonnet-5`, `claude-sonnet-4-6`

Among these eleven IDs, `claude-opus-4-5-20251101` is the one that ends in a date.